Every time the maintainer of a choir's sheet-music library regenerates his GitHub token, he throws away the agent's current run and starts a new one with the fresh value. Claude Managed Agents offers a shorter route: the authorization token of a mounted GitHub repository can be rotated on the existing session by updating that resource. In the Java SDK's beta namespace, the steps are to find the repository's resource ID and then send the new token:

```java
import com.anthropic.models.beta.sessions.resources.ResourceUpdateParams;

var listed = client.beta().sessions().resources().list(session.id());
var repoResourceId = listed.data().get(0).asGitHubRepository().id();

client.beta().sessions().resources().update(repoResourceId, ResourceUpdateParams.builder()
    .sessionId(session.id())
    .authorizationToken("ghp_your_new_github_token")
    .build());
```

The lookup with `get(0)` assumes that the repository is the first resource listed for the session.